**Q: I maintain an MCP server whose set of tools changes while it's running. Does Claude Code have to reconnect to pick up the new ones?**

No reconnection is required from Claude Code 2.1.0 onward. That release added support for MCP `list_changed` notifications, which allow an MCP server to dynamically update what it makes available. The support covers three things: the server's tools, its prompts and its resources. If your server signals its changes through `list_changed` notifications, it can update any of those three on the existing connection to Claude Code.